**Learning each column's type and whether it can be empty**

A developer generating an import form from a warehouse table needs to know what each column holds and which ones reject missing values.

The Amazon Redshift Data API answers with `ColumnMetadata`, an object describing one column. The redshift-api skill reference in Anthropic's claude-tag-plugins repository gives this example, shortened here:

```json
{"name": "id", "label": "id", "typeName": "int8", "nullable": 0, "schemaName": "public", "tableName": "events"}
```

`typeName` is the Redshift/Postgres type name: `int2`, `int4` or `int8`; `float4` or `float8`; `numeric`; `varchar`, `bpchar` or `text`; `bool`; `date`; `time` or `timetz`; `timestamp` or `timestamptz`; `super`; `geometry`; `hllsketch`; or `varbyte`.

`nullable` is a number. A `0` means NOT NULL, and otherwise the value is `1`. In the example, `id` is an `int8` column that cannot be NULL, so the developer marks that form field as required.